# Design note: one variable, three Claude Code recoveries

`CLAUDE_CODE_TMPDIR` is an environment variable that sets where Claude Code keeps its temporary directory, the place where Bash and PowerShell output files are saved. It figures in three recoveries. Each needs a restart of Claude Code, and each asks something different of the directory you pick.

| Problem | The directory should be |
| :- | :- |
| `task output swap refused` | Fresh |
| The same refusal, repeating | Managed by nothing else |
| Disk, quota, or inode exhaustion | On a volume with room |

**Fresh.** The swap refusal means a Bash output path no longer reaches the file Claude Code created. Instead of relocating, you can examine the project's entry under the temp directory, such as `/private/tmp/claude-501/-Users-you-my-project`. If it is a symbolic link or a directory that doesn't belong there, remove the entry itself, never the link's target, and restart.

**Unmanaged.** Repeated refusals indicate a process that replaces, links, or removes entries under the temp directory during the session.

**Roomy.** A full volume or exhausted quota can prevent the output file from being created, in which case nothing runs. Claude reads a result like `The command was not started: this computer's disk is full (ENOSPC) on the volume holding /tmp/claude-501 (Claude Code's temporary directory)`. Relocating is the alternative to freeing space, inodes, or quota. Have Claude rerun the command afterward.

The variable also helps diagnosis. Before v2.1.309, the "not started" message, in both its `(ENOSPC)` and `(EDQUOT)` forms, named no directory, so the volume to check was the one holding `CLAUDE_CODE_TMPDIR` or the system temp directory, such as `/tmp`.